A Bash command flagged `Dangerous rm operation not ruled out` reaches your `canUseTool` approval callback even when a Claude Agent SDK session is set to skip permission prompts. So do recognized critical-path removals, tools that require user interaction, and connector tools your organization has set to `ask`. Outside a cloud session, custom tools marked `always_ask` by your application arrive there as well. These calls are exceptions to the automatic approval in `bypassPermissions` mode.